An investor is looking at a regional home care business whose growth plan assumes that twice the care hours will require twice the office staff. She wants evidence on whether that link always holds.

Anthropic's case study on Zingage offers one counterexample. Zingage is an AI agent platform that automates the operational back office of home care agencies, with Claude powering its reasoning layer. At one agency, managed care hours went from 4,000 to 8,000 per week with the same team size. The study also reports a 97%+ automation rate, with two conditions attached: the rate applies to targeted workflows, and it was reached once Zingage was fully deployed. The investor should note that the doubling of hours is one agency's result.